Resuming a Compliance API Activity Feed read from the shell takes four inputs: a key with the `read:compliance_activities` scope, the `anthropic-version: 2026-10-21` header, a page size of at most 5,000, and the `first_id` saved from an earlier response. That saved ID goes into `before_id`, which makes this a cursor-driven request for newer activities:

```bash
curl --fail-with-body -sS -G \
  "https://api.anthropic.com/v1/compliance/activities" \
  -H "x-api-key: $ANTHROPIC_COMPLIANCE_ACCESS_KEY" \
  -H "anthropic-version: 2026-10-21" \
  --data-urlencode "limit=5000" \
  --data-urlencode "before_id=activity_01DeFgHjKmNpQrStUvWxYzAb"
```

Replace the sample `activity_01DeFgHjKmNpQrStUvWxYzAb` with your own cursor, copied exactly as the feed returned it.